Files that Claude Code had extracted from an MCP bundle (`.mcpb` or `.dxt`) were deleted along with their plugin starting in version 2.1.326 (November 16, 2026). If two plugins used one bundle and only one of them was removed, the extracted files stayed, since the deletion was skipped for a bundle that another plugin also used. This cleanup was added to plugin uninstall.